**Zoho Solo in the Claude marketplace**

Zoho Solo is an entry in the Claude marketplace, found at claude.com/marketplace/plugins/zohosolo. The product behind the entry goes by two names on its listing: the Zoho Solo MCP Server and the Zoho Solo MCP connector. MCP stands for Model Context Protocol. Both names refer to the same offering, which the listing describes as a way for AI assistants to manage day-to-day business operations using natural language. The page carries an "Add to Claude" link, which opens in a new tab.

The connector's reach is defined by the business data it can work with. Six kinds are named: contacts, tasks, events, expenses, invoices, and payments. The list is open-ended, since the listing closes it with "and other business data" without naming what that further data includes.

What the connector can do with records comes with a condition attached. According to the listing, the Zoho Solo MCP connector can create, update, and manage business records and activities "with the required permissions." Those abilities therefore depend on the permissions being in place. The listing does not spell out which permissions these are.

Taken together, the description has three parts: requests made in natural language, a range of business data running from contacts to payments, and the ability to create, update, and manage records once the required permissions exist.